**`/cma-server/readyz`**

`/cma-server/readyz` reports whether a self-hosted Claude Managed Agents server is ready. On the Docker Compose stack, call it like this:

```bash
curl -s http://127.0.0.1:8400/cma-server/readyz
```

A ready server answers with `"status":"ready"`. Right after start, the answer can be `"status":"degraded"` for a few seconds while the first checks run. Troubleshooting is needed if the status stays `degraded` or comes back as `"status":"not_ready"`.